Imagine a Claude assistant feature whose requests arrive with a summary of the user's previous conversations. A test case containing only the new message would be missing something the feature's entry function consumes. The same gap appears if the feature expects an uploaded image or PDF, profile data or other user metadata, or earlier turns supplied as a conversation prefix. A complete eval case bundles the message with every such item that the feature needs.